# Decision Guide: Workflow or Agent for a Claude Application?

Applications built with Claude follow one of two main architectural patterns, and each has strengths and costs that fit different situations. A **workflow** is a set of calls to Claude laid out in advance for a known problem. An **agent** is Claude equipped with basic tools and left to plan how to use them. The questions below help you choose.

**Can you picture the steps before the application runs?**
If you can sketch the flow of steps ahead of time, build a workflow. That ability to see the sequence in advance is the signal that the pattern fits.

**Does the product need to handle a wide variety of tasks?**
Breadth is where agents are strong. An agent offers far more flexible task completion than a workflow, because the pattern leaves Claude free to combine its tools in unexpected ways across many kinds of task. The user experience can be more flexible as well.

**Are you drawn to an agent because it is technically interesting?**
That is not a sufficient reason. An engineer's primary goal is to solve problems reliably. Users probably do not care that a fancy agent sits behind the product, and what they want is something that works 100% of the time.

**Are you still undecided?**
The general recommendation for building with Claude is to implement workflows wherever possible. Turn to an agent only when one is truly required.